To get a full GoHighLevel workflow from an ordinary description, including the trigger, the waits, the conditions and message texts that are ready to use, a user of the Workflow Builder for GoHighLevel plugin in the Claude marketplace relies on one skill. That skill also checks the workflow and stores it as a draft once the user has approved it. Its name is design-automation.